`last_error`, under `delivery_health.traces` in the `anthropic_telemetry_destination` data source of Anthropic's Terraform provider, is a message describing the most recent failed delivery to an OpenTelemetry destination. Example messages are `temporary DNS failure`, `TLS failure`, `timeout`, `connection failure`, `invalid address`, `HTTP error (status 503)` and `redirect (status 301)`. One message covers two cases: `invalid address` appears both for a hostname that doesn't exist and for an address that isn't publicly routable.